An engineer budgeting a speedup for a Claude API application needs to know which changes add to the price of each task, and by how much. The amount has to be looked up on the up-to-date documentation page for the change in question. The changes that need this lookup include a higher effort level, a larger model, concurrent subagents, hedged requests, keep-alives, a longer cache duration, pre-warming and fast mode. Together, these eight are known as the paid latency levers.